Recomputing the headline number is one of the must-pass checks in `/claude-api hillclimb`, the workflow for improving a Claude-powered app against a fixed eval. The headline number is the figure you intend to report. You derive it yourself from the per-instance values in `results.jsonl`, the raw per-case results, and you do not accept an aggregate field found in a manifest. The reason is that aggregation mixups, such as a sum used in place of a mean, generate phantom results indistinguishable from a breakthrough until someone checks them by hand.